**One helper for interactive and quiet modes**

*My Rust app has a verbose mode that prints Claude's reply live and a quiet mode that only wants the end result. Can both go through `final_message()`, or do they need different API calls?*

Both can. On a stream opened with `accumulate()`, the Claude API Rust SDK lets you await `final_message()` after a `try_next()` loop, or right away with no loop at all:

```rust
let mut stream = client.messages().create_stream(params).accumulate().await?;
if verbose {
    while let Some(event) = stream.try_next().await? {
        if let Some(text) = event.text_delta() {
            print!("{text}");
        }
    }
}
let message = stream.final_message().await?;
```

Verbose mode prints the text deltas first; quiet mode skips the loop. Either path ends with the complete message.